**Q: We restricted Claude Code models with `availableModels` in our Claude Enterprise managed settings. I assumed that list already covers the "Default" choice too. Does it?**

Covering the Default model option takes a second key. `availableModels` is the allowlist that restricts model selection in Claude Code, and setting `enforceAvailableModels` to `true` extends that allowlist to the Default option:

```json
{
  "enforceAvailableModels": true
}
```

Add it to the managed settings that hold your `availableModels` list. Managed settings are organization-wide and cannot be overridden by user or project settings. On Claude Enterprise, an Owner or Primary Owner edits them in the admin console under Organization settings, Claude Code, Managed settings. IT can also deploy them as a `managed-settings.json` file. The two channels don't merge: if server-managed settings deliver any keys, the file is ignored.